Amara is coding a mock-interview practice site. When the coach's request to record reaches a candidate, her app has to show a yes-or-no prompt and send the answer back.

In the Zoom Video SDK for Web, participants must consent when individual recording is enabled. Apps handle this by listening to the `individual-recording-change` event. The React example in the Zoom plugin from anthropics/knowledge-work-plugins sets `showConsent` to true when the event's state is `'Ask'`, which displays a dialog reading "The host would like to record this session. Do you consent?" Its Accept button awaits `recordingClient.acceptIndividualRecording()`, its Decline button awaits `recordingClient.declineIndividualRecording()`, and each then hides the dialog:

```typescript
const acceptConsent = async () => {
  await recordingClient.acceptIndividualRecording();
  setShowConsent(false);
};

const declineConsent = async () => {
  await recordingClient.declineIndividualRecording();
  setShowConsent(false);
};
```

Here `recordingClient` is the object returned by `client.getRecordingClient()`.